Samir, a learning and development specialist at a logistics company, must lead a lunchtime session on working with AI this week. A multi-lesson course will not fit his schedule, so he needs something he can get through in about half an hour.

The "Teach and facilitate" group in Claude Academy's AI Fluency collection has three tutorials that suit him. "Getting good at Claude: A research-backed curriculum" takes 6 minutes. "Anthropic Education Report: The AI Fluency Index" takes 10 minutes. "A discussion guide for the AI Fluency Index" also takes 10 minutes and goes with that report. Together the three run 26 minutes. When Samir has more time, the same group offers two courses: "Teaching AI Fluency" (7 lessons, 1 quiz) and "AI Fluency for pK-12 Train the Trainer" (4 lessons).